**Code review: selecting an agent configuration by product bounds (Python)**

This code is adapted from the Claude Cookbook notebook on Claude API latency optimization (November 2, 2026). `RACE` holds the measured results of the notebook's settings sweep and `MEASURES` maps each product to its metric. Both are notebook objects, not part of the `anthropic` Python SDK.

```python
@dataclass(frozen=True)
class Bounds:
    """What a product fixes before it looks at any result"""
    bar: float
    metric: str

    def outside(self, cfg):
        return "under the bar" if RACE.value(cfg, "correct") < self.bar else ""

PRODUCTS = {name: Bounds(bar=0.95, metric=metric) for name, metric in MEASURES.items()}
SETTINGS = list(RACE.settings)

bounds = PRODUCTS["Chat agent"]
inside = [cfg for cfg in SETTINGS if not bounds.outside(cfg)]
inside.sort(key=lambda cfg: RACE.value(cfg, bounds.metric))
pick = inside[0]
for cfg in inside[:8]:
    tied = cfg != pick and RACE.versus(cfg, pick, bounds.metric).verdict == "not significant"
```

**Criteria come first.** `bar` is the share of tasks the product needs right, and `metric` is one of "p50", "p90", "first token p50" or "first token p90". A product fixes both before seeing results, and the dataclass is frozen.

**One metric per product is deliberate.** No configuration won on every measure, so the chat agent ranks by median (p50) time to last token, meaning the full answer, while the phone line ranks by 90th percentile (p90) time to first token.

**Filtering precedes sorting.** A setting below 0.95 cannot become `pick`, however quick it is.

**The tie check matters.** In the chat agent ranking, the leader had a p50 of 2.3s, and two settings were statistically tied with it at 2.4s. One was Opus 5.5 at low effort with fast mode plus prefetch (97.7%). The other was Opus 5.5 at medium effort with fast mode, prefetch and bigger pages (97.9%). Fast mode speeds up output, prefetch saves the agent's first lookup, and bigger pages is an option on its lookup tools. All eight rows shown were Opus 5.5 with fast mode.